**Verifying that the first-byte deadline took effect**

After rolling out a first-byte deadline to developers behind a Claude apps gateway, you may want proof that it cut short a streaming request's wait for headers. The evidence is on the developer's side. Ask someone who has `CLAUDE_STREAM_FIRST_BYTE_TIMEOUT_MS` set, on Claude Code v2.1.307 or later, to launch Claude Code with debug logging turned on. In the resulting log, the deadline's firing shows up as the string `[first-byte] no response headers`.